A new clinical reviewer at a Medicare Advantage plan has been asked to try an AI-assisted review workflow, and she wants one list of everything it can look up. The Prior Authorization Review Skill, a Claude Code skill in Anthropic's `anthropics/healthcare` GitHub repository, includes such a list. It is titled "Healthcare MCP Tool Reference" and sits at `plugins/healthcare/skills/prior-auth/references/tools.md`.

The file is a quick reference to the tools of four MCP connectors, each a group of named lookup tools. Clinical Trials covers studies on ClinicalTrials.gov, CMS Coverage covers Medicare coverage policies, ICD-10 covers diagnosis codes, and NPI covers provider records. Each connector has a table pairing tool names with their purposes, such as `trials_search`, `cms_search_all`, `icd10_validate` and `npi_lookup_provider`. The skill produces draft recommendations only, and the payer organization remains fully responsible for final authorization decisions.